`opts.label` is the setting that the math-olympiad skill, in Anthropic's anthropics/claude-plugins-official repository, tells Claude to use when batching several problems in one Workflow. Every `agent()` call gets a label that includes the problem ID, for example:

```
label: "P3:solver:2"
```

The skill warns that without labels, 36 results come back with no problem association. Problems run in parallel, and the label is what matters, not the ordering.